`landlock`, in an NVIDIA OpenShell policy, refers to Landlock, the Linux kernel feature that enforces the paths listed in `filesystem_policy`. Two values decide what happens when the kernel cannot enforce those paths. With `hard_requirement`, the sandbox does not start. With `best_effort`, which is the default, the sandbox starts without the path rules. It is one of the three parts of `policy.yaml` in the anthropics/claude-quickstarts OpenShell demo for Claude Managed Agents.